**How do I say yes or no, programmatically, when a request for a higher spend limit is waiting in my Claude API organization?**

Send a `POST` to the request's path with an action suffix. The Claude API's beta Spend Limits API has one endpoint that approves a pending spend limit increase request and another that denies it. They differ only in the final path segment, `/approve` or `/deny`.

```
POST /v1/organizations/spend_limit_increase_requests/{spend_limit_increase_request_id}/approve
POST /v1/organizations/spend_limit_increase_requests/{spend_limit_increase_request_id}/deny
```

Fill in `{spend_limit_increase_request_id}` with the ID of the request being decided. Both endpoints act on requests that are pending.